**A `wrkspc_` value in the response headers**

While logging Claude API responses, a developer may notice a header whose value starts with `wrkspc_`. That value is the ID of the workspace to which the API key or access token on the request resolved, and the organization's default workspace is reported just like any other. Responses began carrying it on August 11, 2026, under this name:

```
anthropic-workspace-id
```